**Q: My product affects both finance managers and CFOs. I was planning to use one interview script for both. That's fine, right?**

Anthropic's guide "The Founder's Playbook: Building an AI-Native Startup" advises against it. Its Idea stage chapter uses that same pair as an example: a finance manager and a CFO have different relationships to the same problem, and a single interview framework will flatten that distinction. When a startup hypothesis involves more than one persona, meaning more than one type of person who has the problem, the guide says Claude can design a different question set for each. In your case that means one set of questions for the finance managers and another for the CFOs.